**Code review: a Python summarizer for Cowork OpenTelemetry activities**

This function takes one `org_cowork_otlp_settings_updated` activity, already parsed into a dict from the Claude Compliance API feed (`GET /v1/compliance/activities`).

```python
def summarize(a):
    if not a.get("new_otlp_content_capture"):
        print("content capture off")
    if not a.get("new_otlp_endpoint"):
        print("endpoint removed")
    old = a.get("previous_otlp_endpoint") or ""
    if not old.startswith("http"):
        print("bad previous endpoint")
```

**Comment 1.** The first check merges null with an empty list. `new_otlp_content_capture` and `previous_otlp_content_capture` hold a sorted list of category names, after and before the change. An empty list means content capture is explicitly turned off, while null means the settings are not set or this update did not modify them.

**Comment 2.** The second check has the same flaw. Only an empty string means the endpoint was cleared. Every `previous_otlp_*` and `new_otlp_*` field is null both when the setting is unset and when the update left it alone, so null alone does not show that a setting is unset.

**Comment 3.** The prefix test rejects legitimate values. An endpoint entered as only a host and port, without a scheme, is recorded as entered. `previous_otlp_endpoint` can also be `<redacted>` (the endpoint was set, and its value is not recorded) or `<unavailable>` (whether it was set is not recorded). `<unparseable-url>` is the marker for an endpoint entered in some other form, such as text that is not a URL or a URL whose port is not a number.

```python
def summarize(a):
    if a.get("new_otlp_content_capture") == []:
        print("content capture explicitly off")
    if a.get("new_otlp_endpoint") == "":
        print("endpoint cleared")
    if a.get("previous_otlp_endpoint") == "<unparseable-url>":
        print("previous endpoint was entered in another form")
```